An admin at a furniture retailer plans to switch off outside tool connections for the whole company, and the delivery-support team asks which of its scripts will break. The team builds on Claude Managed Agents (beta), and the switch is the Claude Console setting that turns off the MCP connector, the feature that links agents to Model Context Protocol (MCP) servers. While it is off, three operations fail:

- creating a session whose agent has MCP servers, such as the agent that queries courier tracking;
- updating a session to add an MCP server;
- validating an MCP OAuth credential in a vault, the registered collection of credentials that sessions reference.

Sessions already running continue without their MCP tools and emit an `mcp_connection_failed_error` per server at the start of each turn. The setting is not available on Amazon Bedrock.